**What should a connector built with the Small Business plugin's build-connector skill show when it can't reach the other system?**

It should say plainly that the fetch failed. The build-connector skill in Anthropic's Small Business plugin tells Claude to keep two cases apart, "no records" and "could not fetch," and to surface the second one to the owner. Its example message reads:

```
Work orders: unavailable — ServiceTrade returned an auth error. This is a
connector problem, not an empty queue.
```

The message marks the data as unavailable, gives the cause (an authentication error from ServiceTrade), and tells the owner that the queue is not actually empty. This guidance is how the skill guards against silent failure, where a broken connector returns nothing and the owner takes that as the truth.